Rendering a product video can take ten minutes at an online jewelry shop. Its marketing assistant has Claude's script request renders, and the long ones keep failing even though the render server eventually finishes.

The assistant uses programmatic tool calling on the Claude API, where code in a code execution container (tool version `code_execution_20260120` or later) pauses until the application returns a `tool_result`. That wait has a limit. If the result doesn't arrive within about 4 minutes, the pending call raises a `TimeoutError` inside Claude's running code.

Two measures help prevent it. The developer implements timeouts in his own tool execution, so the application replies before the window closes. He also considers breaking the long operation into smaller chunks, for example one tool call per scene instead of one for the whole video. If his own timeout fires, he can return the error text as the `tool_result` content.